**Combining tool search, context editing and programmatic tool calling**

*I thought I had to pick just one of Claude's token-saving features per agent. Is that right?*

No, one agent can use all three together, because each removes something different from what Claude reads. Take an agent with 60 tools that investigates failing payments in an online store running 30 services:

- **Tool search** keeps most of the 60 tool definitions out until Claude looks a tool up.
- **Context editing** (in beta) clears the old logs Claude no longer needs.
- **Programmatic tool calling**, where Claude writes code that calls the tools, passes Claude only the 3 services that fail most.

Begin with whichever feature matches where your agent's tokens go, then add the others that fit.